After a regional conference, the organizer has a pile of attendee responses still coming in and a committee meeting in two days. She needs to know what people kept mentioning and whether first-day attendees felt differently from second-day ones.

According to its marketplace listing, the Jotform connector for Claude lets users view submissions, meaning the completed responses to a form, in real time. The listing also says that users can filter responses using natural language, summarize feedback, compare results, identify trends, uncover recurring themes and generate actionable insights from their form data. She can therefore ask in plain words to see only the responses from the first day, then ask for a comparison with the second, and then request a summary of the recurring themes. The listing says this review and analysis happens without leaving Claude.